Claude's Microsoft 365 connector reads several file types from SharePoint and OneDrive: Word, Excel, and PowerPoint files, PDF, and plain-text formats such as `.txt`, `.md`, and `.csv`. Support for the Office formats extends to older `.doc`, `.xls`, and `.ppt` files. Other formats can't be read, and OneNote is one of the formats the connector can't read.